**What has to be set up before Claude Cowork knows anything about my sales pipeline?**

Anthropic's webinar "How Anthropic's sales team run their week with Cowork" names three things to wire up when setting Claude Cowork up for sales: connectors, context, and skills. The purpose of that setup is for Claude to know your pipeline, your accounts, and the report formats that your leadership expects. Setup is one of the webinar's three learning topics; the others are three sales workflows and how to stay in control of them.